**Q: Where does Claude Desktop on 3P keep memory, and does any of it leave my machine?**

Claude Desktop on third-party (3P) stores its memory files, the short Markdown notes that Claude keeps about you, on the device under this path:

```
local-agent-mode-sessions/.../memory/memory/
```

The app doesn't sync them to a server. The files themselves leave the device if you export them or an administrator copies them.

Their contents are a separate matter. Whatever Claude reads from the files becomes part of the session, so that text goes to your configured inference provider along with the rest of the conversation.